Threshold compaction fits two kinds of workload especially well. One is chat-based, multi-turn conversation in which users are meant to stay in a single chat for a long period. The other is the task-oriented prompt that requires a lot of follow-up work, often tool use, and might exceed the context window. In both, this beta feature of Claude Platform has the API summarize older context automatically when input tokens reach a threshold set on the request.